**Q: Where should a Claude Managed Agents agent save its final output, and how do I get it out?**

The convention in Claude Managed Agents is for the agent to write deliverables to this directory in its sandbox:

```
/mnt/session/outputs/
```

You then fetch them through the Files API, scoping the request to the session with this query parameter:

```
?scope_id=<session_id>
```

Files that a session produced are scoped to it and are deleted along with it, so download the deliverables you want before deleting the session.